The Anthropic SDK's refusal-fallback middleware, which resends a declined request (`stop_reason: "refusal"`) to a fallback model, acts on requests sent through the client's beta Messages namespace. The spelling varies by language:

| SDK | Namespace |
| --- | --- |
| Python | `client.beta.messages` |
| C# and Go | `client.Beta.Messages` |
| Java | `client.beta().messages()` |
| PHP | `$client->beta->messages` |

The middleware must also be registered, because it doesn't run otherwise.